**Recipe: totaling dollars per cost code with the Python SDK**

This recipe is for a Claude Enterprise organization whose claude.ai projects carry a project tag (a label with a key and a value) under the key `cost_code`. It reads a Usage and Cost Analytics API cost report grouped by project and tag, a beta feature, and adds up what each code owes. It needs an Analytics API key with the `read:analytics` scope in `ANTHROPIC_API_KEY`.

```python
from collections import defaultdict
from decimal import Decimal

import anthropic

client = anthropic.Anthropic()

rows = client.beta.organization.analytics.cost.list(
    starting_at="2026-11-01T00:00:00Z",
    ending_at="2026-12-01T00:00:00Z",
    group_by=["claude_project_id", "tags.claude_project[cost_code]"],
    limit=1000,
)

totals = defaultdict(Decimal)
for row in rows:
    code = (row.group.tags or {}).get("claude_project", {}).get("cost_code")
    totals[code] += Decimal(row.cost.amount) / 100

for code, dollars in totals.items():
    print(code, dollars)
```

Each row carries `starting_at` and `ending_at`, a `group` object holding `claude_project_id` and the tag value at `tags.claude_project.cost_code`, and a `cost` object with `currency`, `amount`, `list_amount` and `requests`. The `or {}` and chained `.get` calls let rows without a tag value fall under `None` instead of raising an error.

Dividing by 100 is required because the API expresses money as a decimal string in cents; `"86400.000000"` turns into 864 dollars.

The script sums `amount`, the post-discount, pre-credit cost, which is the figure meant for charging departments. Summing `list_amount` would give cost at list prices instead. Two cautions belong beside the output: the `amount` total might not match the invoice, and on a seat-based Enterprise plan both figures leave out usage that seats cover.